`rbac_group_id` is the single path parameter of the List RBAC Group Members endpoint in the Claude API (beta, Claude Enterprise organizations only). It is a string holding the ID of the RBAC Group whose members are to be listed, and it sits between `rbac_groups` and `members` in the URL:

```
GET /v1/organizations/rbac_groups/{rbac_group_id}/members
```

The endpoint has no other path parameter.